The Inspector is a resizable side panel in the Claude Console's session viewer for Claude Managed Agents (beta). It has five tabs: Session, Events, Tools, Resources and Threads. The Session tab holds the session's details and metadata and shows its cumulative cost over time. When the session has a budget, meaning a spend limit, this tab also shows spend against that budget.